**Q: Account team gave the green light to move our ZDR-marked customer to EFS. Once I re-mark them, can I point their traffic at the EFS workspace right away?**

No. Anthropic has to approve the customer's user profile first. For a customer whom you marked as eligible while you had only the zero data retention (ZDR) terms, the work left after the confirmation runs in this order:

1. Move their ZDR requests to 30-day retention, or pause those requests.
2. Remove the existing mark.
3. Mark the customer again.
4. Check their status.

Only when the status shows that Anthropic approved the user profile do you move their requests to a workspace with Enterprise Frontier Safeguards (EFS) on. Keep in mind that these steps end the customer's ZDR on Claude Platform, which is why the account team's confirmation comes before them.